**Reading the signals after you change the inference provider**

A self-hosted Claude Managed Agents server reports on its model connection through the server log and through session events. Each signal below supports a limited conclusion.

| Signal | What it tells you |
| --- | --- |
| Log line `level=INFO msg="upstream credential resolved" provider=bedrock` (the Amazon Bedrock example) | The server found a credential for the provider. Look for it after you change the settings and restart. |
| `session.error` on the first turn that uses a model | The model may be missing from your account. The credential line doesn't prove that a model is enabled. |
| `session.error` of type `model_request_failed_error`, with a log line containing `credential supplier failed` | Under the `oauth_exchange` supplier, your assertion callback or your OAuth token endpoint failed. The log line gives the reason. |
| Every turn fails through a gateway named in `ANTHROPIC_BASE_URL` | The gateway might be rejecting the server-side fallback field or header. |

An `oauth_exchange` failure ends the current turn only. The session remains usable, so there is no need to create a new one.

The last row concerns a model gateway that accepts Claude API requests under the default provider. When the rejected fallback field or header is the reason that all turns fail, turn the feature off in the settings file:

```yaml
inference:
  model_fallback: false
```

Timing matters for a gateway that checks Microsoft Entra ID tokens through `inference.credentials.supplier: azure`. The token is issued to the server's own Azure identity, configured as for Entra ID under Microsoft Foundry. If the gateway's app registration requires an app role and you assign it while the server is running, the assignment takes effect only when the server gets another token. Assigning the role before startup avoids that delay.